**Q: I maintain one caching wrapper for every cloud that serves Claude. Does it need any platform-specific branches?**

It needs one. Prompt caching, in both the 5-minute and 1-hour versions, is generally available on the Claude API, Claude Platform on AWS, Amazon Bedrock, Google Cloud Vertex AI and Microsoft Foundry. Automatic prompt caching is GA on the same five.

The branch is for Bedrock's `bedrock-runtime` endpoint. A request with top-level `cache_control` returns a 400 there, so the wrapper should switch to explicit cache breakpoints whenever it targets that endpoint. This comes up with Claude Fable 5.2 and Claude Mythos 5.2, which Bedrock serves on `bedrock-runtime` only. Claude Opus 5.6 and Claude Sonnet 5.6 are also limited to that endpoint unless the docs add Mantle.